**Where do I start with `certificate signed by unknown authority`? It's in the tunnel client's log, not the setup log, for an MCP tunnel in Claude Enterprise.**

Use the forward proxy procedure for MCP tunnels. Enter it at the step called **Choose what the forward proxy inspects** and work forward. When you get to **Continue the deployment**, there are separate cases, and the tunnel client's version of this error calls for the case for a running stack.

It's good that you noted which log it came from. The setup component can log the same message, and then you follow the same procedure but pick the case for a failed setup at **Continue the deployment**.